The Fast Decision Tree in the Zoom plugin's OAuth 5-Minute Preflight Runbook pairs Zoom OAuth errors with fixes. Error 4709 is a redirect mismatch, solved by fixing the exact redirect URI. Errors 4702 and 4704 mean invalid client, which points to wrong client credentials or the wrong app. Errors 4733 and 4734 are code errors: the auth code is expired or invalid, so the consent flow is restarted. Missing scopes are fixed by adding them and re-authorizing.